**Lazy loading, but for tools**

*Long-time backend dev here. Our internal assistant on the Claude API has grown a big catalog of tools: ticketing, calendars, inventory, deploys. In any other system I'd load these lazily instead of all at once. Does Claude Platform have something along those lines, and what's it called?*

It's called the tool search tool. Its purpose on Claude Platform is to discover tools and load them on demand, which matches the lazy-loading pattern you describe. Keep it separate in your mind from the web search tool, despite the shared word: web search looks things up on the web and cites results, whereas tool search finds tools. For a catalog like yours, tool search is the feature to evaluate.